**I already have an internal service that hands out credentials our model gateway accepts. What's the least I configure so self-hosted Claude Managed Agents uses it?**

With `inference.provider: gateway`, set `inference.credentials.supplier: oauth_exchange`, because the short-lived gateway token settings apply only under that supplier. Then point the required `inference.credentials.assertion.url` at your service, which acts as the HTTP callback that returns a signed assertion. The callback also needs `inference.credentials.assertion.auth.type`.

You can skip the `inference.credentials.exchange.*` settings, which are optional as a group. Without them, the server sends the gateway what the callback returns.

```yaml
inference:
  credentials:
    supplier: oauth_exchange
    assertion:
      url: "https://signer.example.com/assertion"
      auth:
        type: bearer_file
        token_file: /secrets/callback-token
```

The URL and path are examples.